**I chose `inline` JWKS mode for my issuer in Claude's Workload Identity Federation. Anthropic will still pick up new signing keys from my provider on its own, right?**

Not in `inline` mode: there you update the issuer with the rotated keys yourself. The JWKS (JSON Web Key Set) holds the keys Anthropic uses to verify your identity provider's JWT, and the token exchange returns `401 authentication_error` in three related cases: the JWKS fetch failed, the JWKS is stale, or the JWT was signed with a key the JWKS doesn't contain.

The fix depends on the issuer's mode:

- `inline`: update the issuer with the rotated keys.
- `discovery` and `explicit_url`: confirm that the JWKS endpoint is reachable on port 443.

The response says only `Authentication failed`, so check the Claude Console authentication history for the deny reason.